An in-place upgrade to a Claude Team plan from a Pro, Max or Ultra plan bought directly from Anthropic cancels the individual subscription automatically. The user receives a prorated refund for the unused portion of the billing period without requesting it, and unused credits bought directly from Anthropic are refunded too. The prorated refund is issued about 24 hours after the Team payment goes through. Depending on the bank, several more business days can pass before it shows on the statement.